Enterprise-grade security and the ability to digest and act on complex instructions were the two qualities that decided one customer support company's choice of AI model. After an evaluation of several models, those qualities led it to Claude. As Anthropic's case study on the company recounts, the business making that decision was Decagon, which now builds its AI support agents on Claude.